A developer at a car-rental company has two tickets for its booking assistant: answer an outstanding case from Anthropic, and take the workspace off its current Amazon S3 bucket. She plans to swap the bucket today and reply to the case tomorrow.

The order should be reversed. The bucket is customer-owned storage for Enterprise Frontier Safeguards (EFS), in beta on Claude Platform, and the outstanding item is an EFS Safety Case, answered with a response file. If the bucket is changed or removed first, Anthropic might not read that file.

The safe sequence is to respond to every open Safety Case for the workspace, wait until the cases close, and only then change or remove the bucket. Sending the response isn't sufficient by itself, since the cases need to be closed.